**Billing a two-team developer's Claude Code sessions to the right team**

Suppose one engineer does work for both the platform team and the data team, and Amazon Bedrock costs in your Claude apps gateway on AWS are separated per team through application inference profiles. That engineer can be given the choice of which team each session is charged to. The administrator arranges it by treating the two teams as a pair: the pair receives a dedicated group in the identity provider, and that group receives a policy of its own in the `managed.policies` list of `gateway.yaml`.